**Is there an env var for wheel speed in Claude Code, and can it make scrolling slower as well as faster?**

There is, and it works in both directions. `CLAUDE_CODE_SCROLL_SPEED` multiplies the base scroll distance in Claude Code's fullscreen rendering, which is a research preview:

```bash
export CLAUDE_CODE_SCROLL_SPEED=3
```

Setting it to `3` gives the same feel as the default in `vim` and similar programs. Any positive number up to 20 is valid. Fractions under 1, such as `0.25`, slow down accelerated trackpad and wheel scrolling in terminals that already amplify wheel events. The exception is the JetBrains IDE terminal, where Claude Code ignores the variable.